A release engineer, Jonas, has a build machine that runs Claude Code overnight with nobody at the keyboard. His company is moving developers to signing in to its cloud provider from inside Claude Code, and the machine can't click through a browser page. It has to go on using the credential it already holds.

The change is in-app sign-in, set in the Enterprise Admin Console, and under it Claude Code refuses prompts until a developer signs in. For a computer that must keep its own credentials, such as a CI runner, the answer is the computer's managed settings. Jonas sets the credential there, and those same managed settings must also name his organization. If he leaves out the organization's ID, the computer ignores the Enterprise Admin Console completely.